The chat, file, and project endpoints of Anthropic's Compliance API handle claude.ai content for Claude Enterprise organizations. For reading, they cover chat content, files, and project attachments. For deletion, they remove chats, files, and projects on demand. All of these operations need a Compliance Access Key carrying the relevant scope. An Admin API key, which works for the Activity Feed, does not qualify here.